An IT analyst at a furniture retailer is asked for a staff directory that shows details for everyone on the company's Zoom account, rather than just his own. He wonders whether the admin-level permission opens up a different set of calls.

According to the classic OAuth scopes reference in the Zoom plugin in anthropics/knowledge-work-plugins, it does not. The scope (a named permission an app requests) `user:read:admin` lists the same 15 APIs as `user:read`, among them Get a user, List users, Get user settings, Get a user presence status and Get a user's token. What separates them is the description: `user:read` is "View your user information", while `user:read:admin` is "View all user information". Since his directory is about all users, `user:read:admin` is the one whose description matches the job.